**Mapping notifications to owners: where does the "key disabled" email land?**

**Answer:** The recipient depends on your platform. When a customer-managed key (CMEK), the encryption key you hold in your own key management service, is revoked or disabled, Anthropic usually emails:

| Platform | Usual recipient |
| --- | --- |
| Claude Platform | Organization members who can manage encryption keys |
| Claude Platform on AWS | The person who completed your organization's setup |
| Claude Models on Google Cloud (Anthropic managed) | The person who completed your organization's setup |

The email is usual, not guaranteed. It also covers only revoked or disabled keys: when your key management service can't be reached, no one is told. In the Claude Console, CMEK access comes through Enterprise Frontier Safeguards (beta) or Enterprise Data Controls.